**Briefing: what the Smartling MCP server exposes**

*What it is.* The Smartling plugin in the Claude marketplace is an MCP server, meaning that it places Smartling's translation and localization tools inside an AI assistant. From there, users translate content and manage their Smartling projects, jobs and quality issues.

*Job management.* Translation jobs can be created, monitored and managed through the server. That includes adding content to a job, removing content from it, authorizing work and reviewing the job's history.

*Language assets.* Four kinds of resource can be looked up: glossaries, style guides, translation memory and linguistic packages. The stated purpose of these lookups is to check terminology and brand voice.

*Oversight.* Users can review which vendors and translators are assigned, read word count reports and inspect workflow details. They can also list the projects, users and accounts that exist across their Smartling organization.

*Tool names.* The marketplace listing shows seven tools, all of which begin with the prefix `smartling_`:

- `smartling_execute_read_only_tool`
- `smartling_execute_write_tool`
- `smartling_get_tools_definition`
- `smartling_list_skills`
- `smartling_list_tools`
- `smartling_load_skill`
- `smartling_search_tools`

Two of the seven names contain "execute", one labeled read-only and one labeled write. Two others mention skills, and the remaining three refer to listing, searching or defining tools.